**`mcp__<server>__<tool>`: MCP tool names in Claude Code**

Claude Code names MCP tools `mcp__<server>__<tool>`, where `<server>` is the MCP server name and `<tool>` is the tool it provides. Examples are `mcp__github__search_repositories` and `mcp__filesystem__read_file`. Tools from a server bundled in a plugin carry a scoped server segment instead, as in `mcp__plugin_my-plugin_db__query`. Hook matchers can use regular expressions against these names: `mcp__github__.*` covers all tools from the `github` server, while `mcp__.*__write.*` matches across servers.